Jonas writes software for a bike rental company. He often gives Claude Code loose goals like "make the status page better" and then has to decide for himself whether the work is finished.

Anthropic's AI-native SDLC playbook, published August 21, 2026, advises stating a target and making it quantifiable so Claude can check the work without asking the engineer. Its examples are "All tests in test_status.py pass," "the screenshot matches the attached mock," and "the endpoint returns 200 with the new field".

The playbook also says to make verification part of "done." That instruction lives in CLAUDE.md, the repo file Claude reads at the start of a session: run the tests before reporting a task complete, and show the output. The sample block lists build, test and lint commands, then ends:

```
Run all three before reporting any task complete, and paste the output.
If a test fails, fix the code, not the test.
```